Fatima's company has an account with another model provider. Since she controls the script that launches Claude Code cloud sessions on the company's servers, she plans to add a line that changes the API address so that inference goes there.

She should drop that line. In Claude Code self-hosted environments, in public beta on Team and Enterprise plans, the runner starts her script, called a wrapper, with `ANTHROPIC_BASE_URL` already set. The variable is the API base URL that the child Claude Code process will use. The control plane delivers it for each session, and its value is normally `https://api.anthropic.com`.

A wrapper should not override it. The credential that the session uses for inference is an OAuth token issued by Anthropic, and other providers don't accept that token. Fatima leaves the variable untouched and lets `exec "$CLAUDE_RUNNER_CLAUDE_BIN" "$@"` hand it on to Claude Code as delivered.